Hundreds of learners chat at once in a Spanish role-play app written with the Claude Python SDK. Backup models are already set up through client-side fallback (beta). The developer now wants a chat that was handed over after a refusal to stop going back to `claude-opus-5-5`, and plans to do it with one global object for the whole server.

The right tool is `BetaFallbackState`, but not as a global. It records which model took over, so later turns skip the one that declined, and each conversation needs its own. The same object must also accompany every request in that conversation:

```python
from anthropic import BetaFallbackState

state = BetaFallbackState()  # one per conversation

with state:  # on every turn of that conversation
    response = client.beta.messages.create(
        model="claude-opus-5-5",
        max_tokens=1024,
        messages=[{"role": "user", "content": "Hola, quiero practicar."}],
    )
```

Here `client` is an `Anthropic` client configured with `BetaRefusalFallbackMiddleware`.